`fallback_has_prefill_claim` is a field in a refusal's `stop_details` under fallback credit, a Claude Messages API beta that discounts retries on another model. When it is `true` and server tools have already run, the credit token works only on a retry that continues the partial response. To continue, append the refused `content` as one assistant message at the end, leaving out tool calls that have no result and trimming trailing whitespace. A retry that does not continue can run those server tools again and bill for them again.